`wait` is a Claude Messages API tool, declared in `tools` with type `wait_20261101`. It is the tool for the model to call when it has nothing to do until a running tool call has a result. Despite the name, the API itself does no waiting. After a `wait` call, the developer's code determines when the next request is sent.

```json
{
  "type": "wait_20261101",
  "name": "wait"
}
```